`Anthropic::MessageParam` and `Anthropic::MessageCreateParams` are parameter classes in the Anthropic Ruby SDK, which ships comprehensive RBI definitions for the Sorbet type checker. The first describes one message in a typesafe way. The second is the full Params class for a request, which you splat into `anthropic.messages.create` with `**`. Hashes are accepted for the same data, though they aren't typesafe.

```ruby
anthropic = Anthropic::Client.new
params = Anthropic::MessageCreateParams.new(
  max_tokens: 1024,
  messages: [Anthropic::MessageParam.new(role: "user", content: "Hello, Claude")],
  model: Anthropic::Model::CLAUDE_OPUS_5_6
)
anthropic.messages.create(**params)
```